Whether to go ahead with a Claude Enterprise MCP tunnel deployment comes down to a count. A release has three signed artifacts, the Helm chart and two images, and all must pass cosign's signature and provenance checks. If they do, deploy by the digests that were checked, and a team with a private registry copies the release there. If any fails, don't deploy the release. The verification script reports each passing artifact on its own line starting with `Verified`.